The orchestrator pattern in Managed Agents, which splits work between a frontier planner and cheap workers, is not limited to web research. It also suits other token-heavy workloads where a cheap model can handle the reading. Document review and log triage are two examples, since they share the read-heavy, coverage-shaped profile of web research.